# Code Review: Caching Tool Schemas for Claude in Python

**Change under review:** enabling prompt caching for the tools in a Python chat function that calls Claude on Google Cloud's Vertex AI. Prompt caching lets repeated content be read from a cache instead of being processed again.

**Submitted code**

```python
if tools:
    tools[-1]["cache_control"] = {"type": "ephemeral"}
    params["tools"] = tools
```

**What is right.** The target is well chosen. This application sends one unchanging set of tool schemas on each request, and schemas that remain stable across many requests are ideal candidates for caching, unlike dynamic content that changes often and gains nothing. The placement is also correct: tool schemas are cached by putting `cache_control`, set to `{"type": "ephemeral"}`, on the last tool in the list.

**What needs to change.** The assignment writes into the caller's own tool definition. The original schema keeps the `cache_control` field after the function returns, which could cause issues if someone reorders the tools later, since the marked tool may no longer be the last one.

**Requested version**

```python
if tools:
    tools_clone = tools.copy()
    last_tool = tools_clone[-1].copy()
    last_tool["cache_control"] = {"type": "ephemeral"}
    tools_clone[-1] = last_tool
    params["tools"] = tools_clone
```

Two copies are made here. `tools.copy()` produces a separate list, so replacing its final element leaves the original list alone. `tools_clone[-1].copy()` produces a separate dictionary for the last tool, so the new field never reaches the original schema. Copying only the list would be incomplete, because the cloned list would still point at the same tool dictionary.